# Decision guide: which triage, how many, and where it leads

Three decisions shape a run of `/ip-legal:infringement-triage`, a skill in the ip-legal plugin of Anthropic's claude-for-legal repository.

**Which right is at issue?** Claude is instructed to ask this at the top.

- If the concern is confusion, dilution or false advertising, choose trademark.
- If it is substantial similarity, fair use or the DMCA safe harbor, choose copyright.
- If it calls for a claim-chart first pass with a literal read and the doctrine of equivalents, choose patent.
- If it turns on secrecy, reasonable measures and misappropriation, choose trade secret.
- If none fits cleanly, choose "Mixed / not sure" and describe the facts, and Claude helps sort them.

**Is more than one right involved?** Suppose a former employee launches a competing product that nearly copies yours and carries your logo. The skill maps the logo to trademark, the former employee to trade secret, and the near-copy to possible patent, packaging copyright and possible trade dress. Claude runs a triage for each right separately and does not merge them, because every right has its own factors, jurisdictional rules and remedies.

**Which side are you on?** The factors are symmetric, but the destination differs. A potentially senior party, whose position is "mine's being copied," is routed toward an assertion letter. A potentially accused party, whose position is "we might be exposed," is routed toward a risk memo.

Two settings in the practice profile also bear on the result. The "registered in / enforce where" entry fixes the default circuit or jurisdiction test. The stated enforcement posture, whether aggressive, measured or conservative, governs the closing routing suggestion, which should also be consistent with the named approver for that letter type.